# Handover note: you now own the plugin release pipeline

You are inheriting a pipeline that publishes an organization-owned Claude Enterprise plugin through the Plugins API. The plugin is pinned (`served_version_pinned: true`), and most surprises trace back to that.

**What the pin does.** New versions from the API or from a Git synchronization are stored and advance `latest_version_id`, but members stay on `served_version_id` until someone chooses the new version. That gap is where builds get scanned and tested. The pin cannot be undone.

**You are not the only one who pins.** An administrator who chooses a version in claude.ai pins the plugin. So does a member or administrator who publishes a version into it, once the publish goes through. Neither action involves an API call.

**Why the origin of the pin matters.** It decides what happens when an administrator saves a version in claude.ai:

- If the pin was last set through the API, the saved version is stored and is not served until someone chooses it.
- If the pin was last set in claude.ai and the newest version before the save was the served version or a waiting version (one stored pending its content scan), the saved version might become the served one with nobody choosing it. `served_version_pinned` stays `true`.
- If the pin was last set in claude.ai and the newest version was another one, such as our unserved upload, the saved version is stored and needs someone to choose it.

**The habit to keep.** No field shows where the pin was last set. Every run therefore sends `POST /v1/organizations/plugins/{plugin_id}` with the version we want, even when it is already served. A successful request sets the pin through the API again and cancels any wait. Treat an API pin set before November 8, 2026, as set in claude.ai until you replace it this way.